A freelance consultant is setting up a client portal and wants to check that an assistant can handle the app-side chores: new pages, adding people, sign-up settings, the address emails come from, and custom code tied to data.

The Softr connector for Claude, for the AI app builder Softr, includes these application tools:

```
create_application
create_page
add_application_user
configure_application_sign_up
configure_application_email_sender
```

It also includes three tools for code blocks, which the tool names call vibe coding blocks:

```
create_vibe_coding_block
connect_vibe_coding_block_data_source
disconnect_vibe_coding_block_data_source
```

Matched against her list, the first group covers the app, its pages, users, sign-up and email sender. The second group covers creating a code block and connecting or disconnecting its data source.